**Postmortem conventions in the "Ship Your First Managed Agent" workshop**

"Ship Your First Managed Agent" is a workshop sample in Anthropic's GitHub repository anthropics/cwc-workshops. It is not maintained and does not accept contributions. The workshop starts from an on-call dashboard for a fictional e-commerce stack and brings its offline SRE Agent online in four parts on Claude Managed Agents. Part 3 adds memory stores, which hold the team's history and the agent's own notebook, so that the agent recognises patterns and follows team conventions. The file `memory-seed/postmortem-conventions.md` is a seed file that records the fictional team's rules for postmortems, the written reports that follow an incident.

Three of those rules govern how individual details appear in a report.

The first concerns blame. The file opens its list with this line:

```markdown
- Blameless. Name the commit, never the person. Write "commit a1b2c3d", not an author name or email.
```

The hash `a1b2c3d` is only an example of the form. A postmortem that traces a failure to a code change identifies that change by its commit, and it leaves out both the name and the email address of whoever wrote it.

The second concerns time. Every time in a postmortem is given in UTC, and the written format is HH:MM:SS, meaning hours, minutes and seconds.

The third concerns action items, the pieces of follow-up work that a postmortem lists. Each one must carry two things: an owner team and a priority. An item that has only one of the two does not meet the convention.